**Finding out what Anthropic's reviewers test on an MCP connector**

A developer who has built an MCP server for Claude and wants to avoid rejection from Anthropic's directory needs to know what reviewers look at: how tools are designed, whether descriptions carry prompt-injection patterns, and whether the tools work well. Those checks, ordered around the most frequent rejection causes, are collected in the connector pre-submission checklist. For the legal wording behind them, the document to read is the Software Directory Policy. If the submission is a plugin rather than a connector, the right guide is the plugin pre-submission checklist.